# Design note: how Config values flow between levels in Claude for Government

The **Config** page, found under **Settings** in the Claude for Government web portal, sets product behavior for the people an administrator manages. A tenant (the agency's deployment) and each of its organizations get an identical page. The levels are layered, with each one starting from the values of the level above. Because the page looks alike everywhere, a scope bar across the top identifies the level currently being edited.

**A setting that moves in one direction.** **Session idle timeout**, under **Sessions and access**, signs out members who have been inactive. A lower level may make the timeout shorter than the one it inherits, but it cannot make it longer. An organization that wants longer sessions than the tenant allows has no way to set that on its own Config page.

**Values that do not move at all.** A tenant administrator can fix a value for every organization. The steps are to open Config in the tenant view, set the value, choose **Must use this value**, and save. The Claude Desktop banner shows the pattern: under **Appearance**, the administrator turns the banner on, enters its text, and locks it. An owner who then opens the organization's Config sees the banner marked as locked and is unable to change it there.

**Delivery to members.** Saving is the last action an administrator takes, since nothing has to be pushed out. Claude Desktop looks for changes when it launches and again while it is running. If a particular change requires a restart, the app asks the member to restart.